**Is there an Anthropic SDK setting that picks which tracing headers go out with a request? I'd like `traceparent` and nothing more.**

That choice is made in your application's OpenTelemetry setup. The Anthropic SDK writes its headers with whatever propagator you registered, a propagator being the component that puts trace data into outgoing requests.

Two consequences follow. `traceparent` appears on requests to the Claude API only if the W3C trace context propagator is registered. And if your propagator writes baggage as well (the key-value pairs in the `baggage` header), the SDK sends that baggage to the API with every request.

For trace context without baggage, register the W3C trace context propagator and no other. Baggage is how `user.id` reaches API spans, so this setup gives up that end-user tagging.